`steering-examples.json` is the file that gives the steering events for the Valuation Reviewer managed-agent template in Anthropic's anthropics/financial-services repository. The template's README does not list the events itself; under its "Steering events" heading it points to this file. The template lives in `managed-agent-cookbooks/valuation-reviewer` and ingests GP packages, runs a valuation template and stages LP reporting.